**Worked Example: Finding the Best Cash Generator Among SaaS Peers**

Suppose an analyst wants to know which of several software companies is the best cash generator. The comps-analysis skill, from the market-researcher plugin in Anthropic's financial-services repository, directs Claude's metric choices for this comparable company analysis.

*The question.* "Which is the best cash generator?" points to free cash flow (FCF), FCF Margin, FCF Conversion and CapEx intensity, and away from EBITDA and P/E ratios. Had the analyst asked "Which company is growing fastest?", the focus would move to Revenue Growth %, EBITDA CAGR (compound annual growth rate) and User/Customer Growth, leaving out margin metrics and leverage ratios.

*The industry.* Software/SaaS makes Revenue Growth, Gross Margin and Rule of 40 must-haves, offers ARR, Net Dollar Retention and CAC Payback as options, and skips Asset Turnover and inventory metrics. For manufacturers the lists would differ: EBITDA Margin, Asset Turnover and CapEx/Revenue are required, ROA, Inventory Turns and Backlog are optional, and Rule of 40 and SaaS metrics are skipped.

*The multiples.* The skill says always to include three core multiples: Enterprise Value / LTM Revenue, Enterprise Value / LTM EBITDA and Market Cap / Net Income (P/E), where LTM means last twelve months. Its optional multiples go in if data is available, and the first suits this question:

```excel
FCF Yield: =[LTM FCF]/[Market Cap]
PEG Ratio: =[P/E]/[Growth Rate %]
```

*The definitions.* The notes must state the Free Cash Flow formula, Operating CF - CapEx, and explain special metrics such as Rule of 40 and FCF Conversion. They also record the EBITDA method, for which the skill lists Gross Profit + D&A or Operating Income + D&A, and define time periods such as LTM and the CAGR calculation periods.